**Decision guide: will connector file transfers work in this Claude setup?**

Connector file transfers are the Claude feature for sending files to supported connected apps and saving files from them. A connected app is one linked to Claude through a connector. The questions below cover the surface, the plan, and what happens at the first send.

**Which Claude surface is in use?**
File transfers are generally available on the web, Claude Desktop, iOS, Android, and Claude Code. Claude Code on the web is the stated exception, so a person working there is outside the list of surfaces where the feature is generally available.

**Is the account on a Team or Enterprise plan?**
If so, the deciding factor is an owner's action. On both plans, file transfers remain off until an owner turns them on, and a member who finds them off needs an owner to make that change.

**Is the account on the Free plan?**
Free users can transfer files in chats only. Claude's changelog, in the entry that announced the feature, also said the rollout on the Free plan was still under way.

**Has a file been sent to this app before?**
Before the first file goes to a given connected app, Claude asks the user. The check applies to each app, so someone who sends files to two different connected apps is asked before the first file goes to one and again before the first file goes to the other.